An ERP administrator is handed a table that pairs her system's fields with new column names. She wants to see which pairings anyone has actually checked and which ones are waiting on her.

The custom-connector skill in the Claude for Manufacturing plugin requires each row of such a field mapping to keep its evidence. A row carries seven things: the source field, its original value and unit, the proposed destination, the transform it needs, its status, the owner role who confirms it, and the open question.

Status follows a strict rule. A row is *proposed* until instance evidence exists, meaning evidence from the customer's own system, and it becomes *confirmed* only after Step 10, the test against real data. A field with no honest destination is listed as unmapped, together with the reason, so the administrator can see what was left out and why.